**Telling the names apart: Pinata, the Pinata MCP server and the pinata skill**

The word "Pinata" refers to several things in the Claude marketplace listing for the Pinata plugin. This comparison separates them.

| Name | What it refers to |
|---|---|
| Pinata, the plugin | The item listed at https://claude.com/marketplace/plugins/pinata |
| Pinata, the maker | The party credited with "Made by Pinata" |
| Pinata, the destination | The place where files are uploaded, shared and managed |
| Pinata MCP server | The first of the plugin's two components |
| pinata skill | The second component, spelled with a lowercase p |

The plugin is the broadest of the software items in the table, because it bundles the other two. Someone who says "the Pinata MCP server" or "the pinata skill" is naming one part, while "the Pinata plugin" covers the server and the skill together.

Claude and Anthropic have their own places in the listing. Claude is where the user works: according to the description, file uploads, sharing and management on Pinata are done from Claude. Anthropic appears in the "Anthropic verified" mark on the listing, while authorship of the plugin belongs to Pinata.